A kitchen renovation planner stays with a homeowner for months. Its developer faces two separate complaints: the assistant doesn't know the cabinet measurements agreed on last week, and a single long planning session fills up with old supplier lookups.

Anthropic released a beta for each problem on September 29, 2025. The memory tool let Claude store information and consult it across conversations, so it suited the measurements that must carry over from one week to the next. Context editing provided strategies for managing a conversation's context automatically, and its first release cleared older tool results and tool calls as token limits approached, so it suited the crowded session.

One feature worked between conversations and the other worked inside one. The memory tool's beta header requirement was dropped later, on February 17, 2026.